For a veterinary clinic's appointment-reminder service, the code already calls `api.anthropic.com` with an API key. Finance now wants the charges on the company's Google Cloud bill, and the Go developer would rather not reshape every request.

Claude Models on Google Cloud (Anthropic managed) fits. Anthropic operates the Claude API there, so the request format is unchanged: `model` in the body and an `anthropic-version` header. Getting started takes two steps, in order:

1. Set up your account. In the Google Cloud console, the offering is the option labeled **Anthropic managed**. It uses a new Anthropic organization for your project.
2. Make your first request. In the Go SDK the client is `googlecloud.NewClient()`, and it uses Google Cloud credentials, including Application Default Credentials.

Requests go to `claude.googleapis.com`, the URL includes your workspace ID, and the location is `global`. Billing runs through Google Cloud Marketplace.